**Q: I've been treating "main model plus advisor" as the best-practice setup for Claude Code. Is that still what Anthropic suggests?**

It isn't. The advisor, a second and typically stronger model that Claude consults at key moments in a task, is deprecated and turns off in January 2027. Claude Code has been optimized to run without it, and for that reason Anthropic recommends choosing a single strong model instead of pairing two.

You make that choice with the `/model` command, which switches the main model:

```
/model
```

In practice, the decision you used to make about which model should advise becomes a decision about which one strong model should do the work.